**Run, search and list tools in the Adobe Customer Journey Analytics plugin**

The Adobe Customer Journey Analytics plugin for Claude includes one tool with the prefix `run_`, one with the prefix `search_` and three list tools, whose names start with `list_`. Its Claude marketplace listing spells the five names this way:

```
run_Report
search_Dimension_Items
list_Component_Usage
list_FrequentlyUsedWith
list_SimilarTo
```